**Clearing Unapproved permissions requested**

**Unapproved permissions requested**, Slack's message about changed Claude app permissions, is cleared by a Slack workspace admin in either of two ways:

- Go to **Settings & administration** → **Manage apps** → **App requests** and approve the Claude request.
- Open Claude for Slack (claude.com/claude-for-slack), click **Add to Slack**, and approve the consent screen.

The permissions granted are identical, and no uninstall is needed. Afterward, Claude Tag answers `@Claude connect` with a pairing code and no mention of the installation.